**Can an administrator pin how Claude participates in a channel?**

Storing `{"type": "mention_only"}` through the Claude Tag API (beta, Claude Enterprise only) doesn't make that value permanent. If a person then selects another mode, in Slack or in claude.ai, the new mode takes the place of the channel's stored `reply_mode`. An administrator might expect a lock to prevent this, but the replacement still happens under Claude Tag read-only mode.